Marcus, a backend developer, works across three remote machines: two Linux build hosts and a Mac mini. He wants Code sessions over SSH from Claude Desktop on 3P on all three, and he is tempted to reuse a broad admin profile he already has there.

His company sets `inferenceBedrockProfile`, the key that names the AWS profile used for inference credentials. Code sessions over SSH to a Linux or macOS host sign in with that host's own profile of this name. Every user therefore needs the profile on every host, so Marcus creates it three times under the configured name.

Giving that name to admin credentials would be a mistake. Claude's `aws` commands on the host use the same profile, so it should carry inference access only. One exception applies: with `claudeCodeProcessWrapperEnabled` on, a host's launcher leads.